Hana runs a newsroom tool in which one agent hands fact-checking to helper agents. She wants a text log of who spawned whom and who passed notes to whom, since the handoffs are invisible in her interface.

In Managed Agents on the Claude API (beta), the session event stream has three events for this, each written to a specific thread's stream:

- `BetaManagedAgentsSessionThreadCreatedEvent` is emitted when a child thread is created. It is written to the parent thread's output stream, so clients observing the session see the creation.
- `BetaManagedAgentsAgentThreadMessageSentEvent` is an observability event, emitted to the sender's output stream when an agent-to-agent message is sent.
- `BetaManagedAgentsAgentThreadMessageReceivedEvent` is the delivery event, written to the target thread's input stream when the message arrives.

Hana can log creation events for the parent-child structure, sent events for the sender's side and received events for delivery.